To check on bills, a user might ask Claude "Which QuickBooks invoices are unpaid?" To publish, the prompt could be "Post this update to our LinkedIn company page." For ongoing automation, two suggestions are "Sync two apps so new Shopify orders land in Google Sheets" and "When a new lead comes in, add it to my CRM and text me." All four are sample prompts from the Claude marketplace page for the Zapier connector.